A tech lead is planning a quarter of identity work for her team: a sign-up flow, a custom AI agent, a webhook, and a test setup on laptops. She wants to see which of these jobs a single Claude Code plugin could help with. The Ory Agent Plugin, Ory's plugin for Claude Code, lists six skills on its marketplace page. `ory-auth-setup` sets up an authentication system on Ory Network. `ory-build-agent` helps build an AI agent with authorized tool calls. `ory-build-integration` wires an Ory Network integration into an app, and `ory-contribute-integration` authors one for the public ory/integrates repository. `ory-e2b-sandbox` scaffolds an E2B sandbox template gated by Ory auth. `ory-local-dev` runs a local Ory stack. Matching her plan to those names, she finds a skill for each of the four items.